Latency measures waiting time. For a large language model such as the one behind Claude, it is the delay from submitting a prompt to receiving the generated output, so a lower figure means a faster response. Model size, hardware capabilities and network conditions can all affect it, as can the complexity of the prompt and of the response being generated. Keeping it low is crucial for chatbots, real-time applications and interactive experiences.